If a subagent used by a Claude Managed Agents scheduled deployment has been archived, a scheduled run can fail with an unrecoverable error and the deployment pauses automatically; an archived environment is another such error. The beta webhook for this, and for a requested pause, is `deployment.paused`. A rate limit or other recoverable failure causes no pause. Resuming the schedule sends `deployment.unpaused`, and the rest of the family is `deployment.created`, `deployment.updated`, `deployment.archived` and `deployment.deleted`.